**Q: Is there a vetted list of integrations I can plug into Claude Code? I found the connectors at claude.ai/directory but assumed those were for something else.**

Those work with Claude Code. The Anthropic Directory at claude.ai/directory lists reviewed connectors, and they run on the same Model Context Protocol (MCP) infrastructure that Claude Code uses. Any remote server listed there can therefore be added with the `claude mcp add` command. For a remote HTTP server, the syntax is:

```bash
claude mcp add --transport http <name> <url>
```

Replace `<name>` with a name for the server and `<url>` with its address. You should still verify that you trust each server before connecting it, because servers that fetch external content can expose you to prompt injection risk.